The "Suggest patches" job of the Claude Security plugin for Claude Code produces patch files and stops there. It does not apply, commit or push anything. A user who wants a patch applied, or wants it turned into a pull request, asks for that, and Claude carries it out as a separate request that the user can watch.